**We set `CLAUDE_CODE_AUTO_MODE_SERVER=0` ages ago so Claude Code's auto mode does its own safety checks. Will that keep working?**

Only until February 16, 2027, at 18:00 UTC. In auto mode, a classifier checks actions such as shell commands and network requests before they run. From that moment, if `CLAUDE_CODE_AUTO_MODE_SERVER=0` is set, Claude Code v2.1.345 or later stops sending its own classifier requests, whichever provider you use. Outside cloud sessions, it also disregards the `0` from that date and asks the server to check every action that needs a check. If your goal is to avoid those checks for most actions, switch to Manual or Accept edits mode, keeping in mind that Accept edits mode has no safety check.